**Q: My config loader reads everything as text, so my Claude API request contains `"max_tokens": "1024"`. Could the quotes alone explain the 400?**

Yes. A string where an integer is expected is an invalid parameter type, and the Claude API rejects it with 400 `invalid_request_error`. Convert the value so that the body contains `"max_tokens": 1024`.

While you are in that code, check the other structural causes of the same error:

- The request body is malformed JSON.
- One of the required parameters is missing: `model`, `max_tokens` or `messages`.
- The `messages` array is present but empty.

A 400 is not retryable, so the request has to be corrected before you send it again. The `message` field of the error can point to the culprit, as in `max_tokens: Field required`.